`client.beta.sessions.delete(sessionId)` permanently removes a Claude Managed Agents session. Its counterpart in the SDK's beta namespace, `client.beta.sessions.archive(sessionId)`, keeps the session but makes it read-only. Both calls are one-way: a deleted session does not come back, and an archived one has no unarchive operation. Since neither can be reversed, run them only when the user explicitly asks.

```
client.beta.sessions.archive(sessionId)  // read-only, no unarchive
client.beta.sessions.delete(sessionId)   // permanent
```